A litigation associate has spent another long evening searching documents by hand for precedent and wants to know whether legal research can move faster. Anthropic's December 9, 2025 article "How enterprises are building AI agents in 2026" describes one answer: CoCounsel, the AI legal platform from Thomson Reuters, which uses Claude to power it. According to Anthropic, lawyers who once spent hours manually searching through documents can now access 150 years of case law and 3,000 domain experts in minutes. Anthropic gives Thomson Reuters as an example of organizations that treat AI agents as a core part of their infrastructure instead of as experiments.